**Before and after Claude Code 2.1.340: when Claude asks, stops or carries on**

Version 2.1.340 of Claude Code, Anthropic's agentic coding tool, adjusted four situations in which Claude acts on a user's behalf. Two of the changes tighten permission handling, and two let work continue with less interruption.

| Situation | Behavior from 2.1.340 | What the user can do |
|---|---|---|
| A `mv` command in accept edits mode | Claude Code asks before every `mv` | Give headless, background and scheduled runs in that mode an allow rule such as `Bash(mv *)` |
| A browser or simulator action from an MCP server in auto mode | The action is blocked when auto mode's safety check flags it | An allow rule does not override the block |
| Computer use on macOS 15 or later | It works in the background | Change "How Claude uses the apps you allow" in `/config` to go back |
| A cloud scheduled task that asks to open a web page | If nobody answers, Claude searches for the page instead | Answer the request when it appears |

The two permission modes treat allow rules differently in these cases. In accept edits mode, an allow rule is what an unattended run now needs in order to use `mv`. In auto mode, a flagged browser or simulator action, such as a Playwright click, is blocked even if a rule allows it.

The macOS change has a practical purpose: because computer use runs in the background, the user can keep using the Mac while it works.